Screen 2 of the invention-intake skill, "Obviousness flags," belongs to the ip-legal plugin in Anthropic's claude-for-legal repository. It asks whether a person of ordinary skill in the art (POSA) would have arrived at the invention's combination based on what is known. The skill describes this step as a screen and not a § 103 analysis. Accordingly, it tells Claude to flag issues for further investigation and never to conclude either obviousness or non-obviousness.